**I'm new to the organization endpoints in the Claude API. How can I tell who asked for a spend limit increase, and is it always a person?**

The type that answers this is `BetaSpendLimitIncreaseRequestActor`, which identifies who submitted a spend limit increase request. It is not always a user, because the type is a union of two alternatives:

```
BetaSpendLimitIncreaseRequestActor = BetaSpendLimitUserActor or BetaSpendLimitScopedAPIKeyActor
```

A submitter is therefore represented either as a user actor or as a scoped API key actor, and code that reads these beta requests should handle both. A separate type, `BetaSpendLimitIncreaseRequestResolvedBy`, covers who approved or denied the request.